**`ANTHROPIC_AUTH_TOKEN` and `ANTHROPIC_API_KEY` override federation**

`ANTHROPIC_AUTH_TOKEN` and `ANTHROPIC_API_KEY` are environment variables that each take priority over federation. This matters in Linked billing, the beta Claude API feature for billing a customer's organization, where SDK and CLI code uses federation to act as the operator service account (the developer's identity for billed requests). Unset both variables wherever that code runs:

```bash
unset ANTHROPIC_AUTH_TOKEN
unset ANTHROPIC_API_KEY
```

`ANTHROPIC_AUTH_TOKEN` should be set only in the environment that runs cURL requests.